**Q: New to this. Once we've decided to modernize a legacy system, what should we look at first?**

Look at how well you can test. Anthropic's Code Modernization Playbook advises organizations that are beginning code modernization to first assess their testing and validation capabilities. The reason is functional equivalence, meaning that the modernized code does the same thing as the legacy system it replaces. According to the playbook, organizations that have comprehensive unit tests or evaluation suites can validate that the modernized code maintains this equivalence. The playbook places this assessment at the start of its guidance on choosing the right implementation approach.